The file `~/.config/fish/completions/ant.fish` is where a fish user stores completion for the Claude API's command-line tool, whereas a bash user writes to `/etc/bash_completion.d/ant`. Neither script is written by hand, since the `ant` CLI generates both through its `@completion` command. For fish:

```bash
ant @completion fish > ~/.config/fish/completions/ant.fish
```

The bash equivalent:

```bash
ant @completion bash > /etc/bash_completion.d/ant
```